Ingrid's team keeps credentials in AWS Secrets Manager and injects them into containers as environment variables. After she moves the company's Claude sign-in service to a new staging environment, the container fails during startup, although the same config file works in production.

The likely place to look is the `${VAR}` references in the Claude apps gateway's `gateway.yaml`. This form resolves to the environment variable `VAR` at boot, and boot fails if that variable is undefined. It is intended for container environment variables and for AWS Secrets Manager via env injection, which matches her setup:

```yaml
oidc:
  client_secret: ${OIDC_CLIENT_SECRET}
```

Ingrid checks the staging container, finds that `OIDC_CLIENT_SECRET` was never injected, adds it, and starts the gateway again.